Subagents, MCP servers, and custom skills, used alongside Claude and Google Cloud, were the announced toolset for a feedback app that was to be built live at Anthropic's developer conference in San Francisco on May 6, 2026. The plan called for taking that app from zero to deployed in thirty minutes. The Code w/ Claude 2026 San Francisco session that listed these tools was "Building with Claude on Google Cloud."